A live-chat widget for a bike shop prints Claude's reply word by word as it arrives. Occasionally the text just stops, and the developer guesses at the cause with a timer: if nothing new shows up for a while, the widget apologizes.

Streamed responses from the Claude Messages API report a refusal explicitly. The `stop_reason` and the `stop_details` object that describes the refusal both arrive in the `delta` of the `message_delta` event. A handler that listens only for text never sees them.

The widget should handle `message_delta`, read `stop_reason` from its `delta`, and compare it with `"refusal"`. On a match, it removes the partial text already on screen, because output produced before a refusal is incomplete. It can then show the `explanation` from `stop_details`, which is intended for display, when that field isn't `null`.